**Running a Python session without a project's hooks**

To ask Claude about a cloned project without loading that project's settings, hooks, or `.mcp.json` servers, a Python Agent SDK application iterates over `query` inside an async function and starts it with `asyncio.run(main())`:

```python
import asyncio

from claude_agent_sdk import ClaudeAgentOptions, query


async def main():
    options = ClaudeAgentOptions(
        cwd="/path/to/untrusted-project",
        setting_sources=["user"],
    )
    async for message in query(prompt="What files are here?", options=options):
        print(message)


asyncio.run(main())
```

The argument responsible for the skip is `setting_sources=["user"]`. Hooks and MCP servers defined at the account's user level continue to run, and the project's contents can still influence Claude.